**Q: Is the one-hour cache lifetime still pre-release in the TypeScript SDK? Also, when did automatic caching show up?**

The one-hour option left pre-release status in 2025. Version 0.60.0 of the Anthropic TypeScript SDK, dated 2025-08-13, made cache control with a 1-hour TTL (time to live) generally available.

Automatic caching was a separate and later addition. It is also called top-level cache control, and the SDK added it in version 0.78.0 on 2026-02-19. An install between 0.60.0 and 0.77.0 has the generally available 1-hour TTL but predates top-level cache control, so 0.78.0 is the first release to look at if you want both caching features.